**I thought disabling a customer-managed key cut off Claude traffic instantly. Why are requests still working, and once we fix it, do we just wait for the recovery webhook?**

The cutoff isn't instant. Messages API requests can keep succeeding for up to 1 hour after a customer-managed encryption key stops working. A successful test request therefore has two possible readings: the key works, or it failed less than an hour ago. To settle it, send the request again an hour after the `external_key.failed` organization webhook event (beta on the Claude API).

Don't wait for `external_key.recovered` after a fix, because it might not arrive. Repeat the checks yourself: validate the key, then send a Messages API request in each workspace that uses it.

```
POST /v1/organizations/external_keys/{external_key_id}/validate
```